**Syncing several edits without listing paths**

You rewrote one agent's prompt, dropped a field from an environment file, and added a new memory store file. One command covers the tracked files and, in a terminal session, offers to add the untracked one it finds under the directory holding `claude-lock.json`. The dropped field is cleared on the Claude API resource only where the API permits that; otherwise the current value stays, as do values for fields never set. The command is `ant apply` with no arguments, available in `ant` CLI 1.30.0 or later.